**`allowedEgressHosts` and `otlpEndpoint`**

`allowedEgressHosts` and `otlpEndpoint` are keys in the Claude Desktop configuration reference that apply only to third-party deployments, meaning Claude Desktop on third-party platforms. They are two examples of such keys, since the reference describes third-party deployments. The HIPAA configuration for Claude Enterprise doesn't apply to Claude Desktop on third-party platforms, and Anthropic's sample Claude Desktop policy for Cowork (local mode) uses neither key.